# Deciding what Claude Code can do without asking

Olu, a CISO at a university IT department, wants to set which actions the coding agent takes on its own and to stop developers from widening that set. Claude Code checks deny rules, then ask rules, then allow rules. In the baseline configuration, admins supply managed deny and ask rules while developers add their own allow rules.

The locked configuration removes that developer freedom with three settings: `allowManagedPermissionRulesOnly`, so only the admin's rules apply; `allowManagedHooksOnly`, so only the admin's hooks run; and `permissions.disableBypassPermissionsMode`, which turns bypass mode off. A hook is a script, HTTP endpoint or MCP tool that Claude Code runs automatically at a fixed point in a session, such as before a tool call.